Parts lookups and test-drive bookings at a car dealership group run on two internal servers, and both show up in the same log output. The developer needs the result for parts only.

Both MCP servers sit behind an MCP tunnel in Claude Enterprise on Docker Compose, each with its own custom connector in claude.ai. Within 2 minutes of a member's tool call, list the finished requests from `mcp-proxy`, the tunnel stack's proxy:

```bash
docker compose logs --since 2m mcp-proxy | grep "request completed"
```

Two fields answer the question. `request_host` identifies the line: match it to the connector's hostname. For a connector URL such as `https://docs.abc123.tunnel.anthropic.com/mcp`, the hostname is `docs.abc123.tunnel.anthropic.com`. `status` on that line holds the MCP server's response, where `200` or `202` at the time of the request shows that the tunnel works.